**Grouping eval cases by topic or by difficulty**

Whether a case is grouped primarily by topic or by difficulty depends on list order. In `/claude-api hillclimb`, which scores a Claude-powered app on a fixed eval every round, writing `["hard", "topic-a"]` makes `hard` the primary grouping key, because the first element wins. That list is the `tags` key of each `results.jsonl` row. The report also shows what each case asked, so the complete, unabridged prompt text belongs in the row's `prompt` key.